# Design note: how SEP-1686 divides responsibility for tasks

SEP-1686, a Model Context Protocol (MCP) proposal created 2025-10-20, describes the experimental tasks feature that shipped in the `2025-11-25` specification. It is a historical record, so later protocol changes are absent from it. A task wraps a request so that its state can be polled. This note covers what the design fixes and what it leaves to implementers.

## An application-driven split

The receiver, which handles a request, decides which requests support task-based execution and may offer it for none. Managing each task's lifecycle also falls to the receiver. The requestor, which sends the request, is responsible for augmenting it with a task and for polling for that task's result.

## Making support visible

Both servers and clients MUST declare a `tasks` capability during initialization if they support task-augmented requests. The declaration is structured by request category. Boolean properties within it indicate which specific request types support task augmentation.

## Coordinating the first poll

With creation on one side and polling on the other, a race is possible: the requestor might ask about a task that the receiver has not finished creating. The `notifications/tasks/created` notification closes that gap. The receiver sends it immediately after creating the task, and its arrival means the task is ready to be queried through `tasks/get`.

## Leaving the interface alone

The protocol does not prescribe how people see or interact with tasks. SEP-1686 mandates no specific user interaction model, and each implementation may expose tasks through any interface pattern that fits its needs.